**Must the old CA come off the tunnel before the new one goes on?**

*I'm drafting a change request and assumed a tunnel trusts a single CA, so I've asked for a maintenance window to swap it.*

A tunnel isn't limited to one. An MCP tunnel on Claude Platform (research preview) can hold up to two active CA certificates at a time, and that overlap is what allows zero-downtime rotation. The replacement CA can be registered while the current one is still active. Upload it with this endpoint of the Tunnels REST API:

```http
POST /v1/tunnels/{tunnel_id}/certificates
```

Two is the ceiling, so plan the rotation around one outgoing and one incoming CA. The call needs a Workload Identity Federation access token with the `workspace:manage_tunnels` scope, because Admin API keys are not accepted.